**Q: Two things for a dashboard built on the Claude Agent SDK for TypeScript: how long did a shell command run, and where is a foreground subagent's output saved?**

The `task_notification` message answers both, provided your SDK is recent enough.

For run time, read `duration_ms`. Version 0.3.334 added it to `task_notification` for shell commands, and it says how long the command ran.

For the output location, read `output_file`. Version 0.3.331 changed that field to name a foreground subagent's output file. It already named the file for background subagents, so from 0.3.331 it covers both kinds.

A dashboard that needs both pieces of information should run on 0.3.334 or newer.